A veterinary clinic chain keeps a shared folder where staff drop screenshots of the directions they have saved for Claude, and the developer of its training portal wants those texts pulled in automatically. Claude's Compliance API has a user preferences endpoint for this. It returns the instructions saved by current members of the one organization whose UUID appears in the path:

```bash
curl --fail-with-body -sS \
  "https://api.anthropic.com/v1/compliance/organizations/91012d09-e48b-438e-a489-1bebfd8fa6f9/user_preferences" \
  -H "x-api-key: $ANTHROPIC_COMPLIANCE_ACCESS_KEY" \
  -H "anthropic-version: 2026-10-21"
```

The endpoint is in beta, and only Claude Enterprise organizations can use it, so the portal should confirm that the organization's `organization_type` is `claude_enterprise`. People who have left the organization are not covered. The call needs a Compliance Access Key carrying the `read:compliance_user_data` scope. Some members' instructions are withheld and look the same as unset ones.